**Q: My understanding is that Doppel cleans up real customer emails before using them for testing or training. Correct?**

That is correct. Doppel, which detects phishing and other social engineering attacks, puts a real case through a redaction step before it goes into an eval (a test set used to score detection) or a training set. That step strips the recipient and other personal details. Some emails are not used at all: those that touch sensitive categories, such as health information or anything about children, are dropped. Anthropic's case study on Doppel describes both measures as part of how the company protects customer data.